**What to send when a platform has no conversion rate or campaign revenue (commerce-agents)**

Some platforms do not track traffic, conversion rate or average order value, and some marketing channels report no spend or revenue. Anthropic's commerce-agents backends guide forbids filling such gaps with a zero as a placeholder. An unavailable metric series is returned as an empty series plus a note giving the reason. For the business snapshot's absent figures and for a campaign's unreported spend or revenue, the backend returns `None` and briefly explains the gap.